The async tools feature of the Claude Messages API, supported on Claude Opus 4.8 and newer models, covers one category of tool: custom tools. An application makes a call async by answering it with a running result, a `tool_result` block with `status: "running"`, and sending the outcome later. That option exists only if the called tool is a custom tool and the request defines it in `tools`. A call to a tool that the request has stopped defining doesn't qualify. The tool's definition needs no change for its calls to become async.

```json
{ "type": "tool_result", "tool_use_id": "toolu_01", "content": "Started job 12. The tests are still running.", "status": "running" }
```